**Gateway answers 401 to both Claude Tag check requests. Likely cause?**

Usually the gateway is missing the control subject, or it has a wrong issuer, audience, or key setting. The connection check in Claude Tag's Federated agent access sends two tokens. Rejecting the one whose subject isn't your organization with 401 or 403 is correct. The other token is for your **Control subject**, and the gateway must accept it with a 2xx status, so a gateway that turns away every token fails the check.

Confirm that the gateway's configuration includes the **Control subject**, and compare its issuer, audience, and key settings with the expected values. After the fix, run the check again in the **Connect a gateway** dialog.